Two developers maintain a veterinary clinic's appointment assistant on Claude Fable 5.1, and they disagree about whether moving to Claude Fable 5.2 is an afternoon's work or a rewrite. For Messages API code, the move is mostly drop-in. The API surface, always-on adaptive thinking, the restriction on forced tool choice, and the data retention requirement all match Claude Fable 5.1.

Four changes can break their code:

1. A failed prefix check, which catches edits to earlier turns, returns a 400 error.
2. Claude Fable 5.1 can't read thinking blocks that Claude Fable 5.2 produced.
3. The earlier computer use tool, `computer_20251124`, returns a 400 error on every platform except Amazon Bedrock.
4. With the advisor tool (in beta), a Claude Fable 5.2 executor accepts only Claude Fable 5.2 or Claude Mythos 5.2 as its advisor.

They can check the assistant against those four items before sending `claude-fable-5-2`.